**Tax Season Organizer: aggregating by payee**

The `tax-season-organizer` skill in Anthropic's small-business plugin tells Claude, during year-end 1099 prep, to combine payments from all sources and sum them by individual or business entity. Deduplication is done by name, with one limit: payees are not merged automatically. The skill's example is "John Smith" versus "John A. Smith", a pair Claude should flag as a likely duplicate for human review. The rule also appears among the skill's guardrails as "Don't merge payees automatically."